During code review at a freight-forwarding firm, a colleague marks one line of the Claude plugin release script as redundant: it asks for the version that is already live to be made live.

The line should stay. In the Plugins API, a pin keeps members on one version while new uploads are stored unserved. Every successful `POST /v1/organizations/plugins/{plugin_id}` carrying `served_version_id` sets that pin through the API again and cancels any wait, even when the ID is already served. A pipeline therefore sends it on each run, including runs that promote nothing.

The pin has a limit. It always holds back the pipeline's own uploads, but a version that an administrator saves in claude.ai is not always held back.

Claude Enterprise organizations can use this API with an Enterprise Admin API key. Claude Console organizations and those with HIPAA readiness enabled cannot.